A user of Claude Desktop on third-party (3P) may edit a skill, upload a plugin, create a new skill, or ask Claude to save one, and then find that the new version can't be used right away. If the version turns out to fail a check for malicious content, the app blocks it. Both behaviors come from skill scanning, which, when an administrator has enabled it, starts a scan on each of those actions and holds the new version until the scan is done.